**Q: Show me the Python call that creates an External Storage on Google Cloud, and tell me what to keep from the result.**

An External Storage is Anthropic's record of your bucket for customer-owned storage in Enterprise Frontier Safeguards (beta). With the Anthropic Python SDK, you create it through the Admin API:

```python
client = anthropic.Anthropic()

storage = client.beta.organization.external_storage.create(
    display_name="Claude retention",
    provider_config={
        "type": "gcp",
        "project_number": "123456789012",
        "bucket_name": "acme-claude-retention",
        "region": "us-east5",
    },
)
print(storage.id)
```

Keep the `id`, which looks like `estrg_01SDCCSbTxrXDpWc1phhtcfK`, because later steps use it. The response also shows `type` as `external_storage`, `status.type` as `pending_configuration`, and `setup_template_version` as null.